**Comparison: What `:admin` Changes in Zoom's Classic TSP and Tasks Scopes**

Zoom's classic OAuth scopes are named permissions, each associated with a list of APIs. Many come in pairs, with and without an `:admin` suffix. As listed in `classic-scopes.md`, a reference file of the Zoom plugin in Anthropic's knowledge-work-plugins repository, the suffix affects the API list differently in the TSP and Tasks categories.

| Pair | APIs without `:admin` | Difference with `:admin` |
|---|---|---|
| `tsp:read` | List user's TSP accounts; Get a user's TSP account | Adds "Get account's TSP information" |
| `tsp:write` | Add, update and delete a user's TSP account; Set global dial-in URL for a TSP user | Adds "Update an account's TSP information" |
| `tasks:read` | List tasks; Get task details | Same two APIs |
| `tasks:delete` | Delete a task | Same API |
| `tasks:write` | Create a new task; Update task fields | Lists only "Update task fields" |

In the TSP category, the admin scope is larger by exactly one account-level API in each pair. The scope `tsp:read` is described as "View your TSP account info". A fifth scope, `tsp:master`, is for viewing and managing a sub account's TSP account info, and it lists all eight TSP APIs, read and write together.

Tasks behave differently. The scope `tasks:read` concerns a user's tasks and `tasks:read:admin` an account's tasks, with matching APIs. Deletion sits apart in `tasks:delete` and `tasks:delete:admin`. The write pair reverses the TSP pattern, since `tasks:write:admin` has the shorter list. The description of `tasks:write` is "Update or trash tasks", yet "Create a new task" appears under it and not under the admin version.